**Q: Since MCP's `ResultType` includes plain `string`, my client should accept any value a server sends, right?**

No. In the Model Context Protocol proposal SEP-2322 (Multi Round-Trip Requests, created 2026-02-03), `ResultType` is the type of the `resultType` field that identifies what kind of result a message holds, and its open `string` member exists for extensions. Extensions MAY add values, but the supported set MUST be built from the core protocol values, `"complete"` and `"input_required"`, plus the values of supported extensions that are advertised via capabilities. A client SHOULD treat an unrecognized value as an invalid protocol response. An absent field is a different case, where the client should assume `"complete"`. The SEP is Final and does not track later changes to the MCP specification.